A podcast transcription service times each stage of its batch jobs. The developer wonders whether a stage can be left open forever, because after he archived a session mid-job his timer never stopped.

His jobs are workflow runs in Claude Managed Agents dynamic workflows (beta, header `managed-agents-2026-04-01`), and the stages are phases. Two guarantees apply. Every phase that starts also ends. A phase still open when the run ends gets its `workflow_run.phase_ended` ahead of the run's `workflow_run.status_ended`. On a live stream, then, each timer is closed by the time the run's end event appears.

Archiving changes how the events are delivered. Once the session is archived, neither event arrives on the stream. The developer reads them by listing the session's events, and closes his timers from that list.